Summarized thinking, which a Claude API request enables with `display: "summarized"`, has specific streaming timing on Claude Opus 5.6 and Claude Sonnet 5.6: a summary arrives only when its thinking block finishes. TypeScript code that streams from either model receives no summary for a block that is still in progress. The setting involved is:

```typescript
thinking: { type: "adaptive", display: "summarized" }
```